**Which GitHub jobs can act as the Anthropic service account?**

With a workload identity federation rule scoped to a repository's main branch and to push events, the answer is any job that a push to main starts. Control over who pushes there is therefore essential, and main must be a protected branch. Dropping the event condition would widen the answer, as people outside the project can trigger certain other events on main. When simplifying the `match` claims of a Claude Admin API rule for GitHub Actions, keep `event_name` alongside `ref`:

```python
"ref": "refs/heads/main", "event_name": "push"
```